**Q: When srt blocks an SSH connection, can the SSH client itself display my custom denial message?**

It can. For SSH destinations (port 22), Anthropic Sandbox Runtime (srt) also delivers a reason from `network.deniedDomainReasons`, the map of deny entries to explanations, in-band. An SSH client tunneled through a no-auth SOCKS ProxyCommand, such as BSD `nc -X 5`, receives an SSH disconnect before key exchange. The description of that disconnect is the reason, and OpenSSH prints it verbatim.

Such reasons should stay under about 400 ASCII characters and put the imperative first, since OpenSSH truncates the text and escapes non-ASCII characters.